`A result arrived.` is the recommended text for answering Claude's call to the `wait` tool, and it also applies during early shutdown with async tools on the Claude Messages API. When an application closes a running call with a `failed` result, it checks the final response stored in `messages`. Any `tool_use` block there that lacks a result gets its answer alongside the `failed` result, in one message. One example is a wait call that the application had been holding.